**build-mcpb**

`build-mcpb` is the packaging skill of the MCP Server Dev plugin for Claude. It takes a local stdio MCP (Model Context Protocol) server and packages it together with its runtime into an installable bundle, known as an MCPB bundle. The resulting bundle requires no Node.js or Python on the machine of the user who installs it.